**Support ticket: bringing last season's memory back to a league-scheduling agent**

**Customer:** We run a scheduling agent on Claude Managed Agents for an amateur football league. Last season its memory store, the persistent container for its notes, held pitch preferences. We archived it in the spring. How do we reactivate it and plug it into the session that is running now?

**Support:** Neither step is available. ArchiveMemoryStore cannot be reversed, because the API has no unarchive operation. An archived store accepts no writes and cannot be attached to a new session. Separately, a session that already exists cannot gain a store, archived or not. Attachment happens only when the session is created, through an entry like this in `resources[]`:

```json
{"type": "memory_store", "memory_store_id": "..."}
```

**Customer:** Are the notes lost, then?

**Support:** No. Reads through the API still work on an archived store, and so do deletes and redaction. You can read the old notes, write them to a store that is not archived, and list that store in `resources[]` when you create the next session.

**Customer:** Nobody kept the old store's ID.

**Support:** Find it with ListMemoryStores, `GET /v1/memory_stores`. The `include_archived` parameter controls whether archived stores are returned, so set it to include them. If you remember roughly when the store was made, `created_at_gte` and `created_at_lte` restrict the results to that creation window.

**Customer:** Which beta header do those calls need?

**Support:** Memory store requests use `agent-memory-2026-07-22`, while session requests use `managed-agents-2026-04-01`. Sending both on a memory store request returns a 400. The SDK sets the appropriate header for you.